**Viewing captured Zoom frames**

After an application has written YUV420 (I420) frames from the Zoom Windows Meeting SDK into `output.yuv`, playback needs four settings on the command line: the format (`-f rawvideo`), the pixel layout (`-pixel_format yuv420p`), the dimensions (`-video_size 1920x1080`) and the rate (`-framerate 30`). These values are for a capture of 1920x1080 frames. The tool that the Zoom plugin's Windows guide uses for this is `ffplay`:

```bash
ffplay -f rawvideo -pixel_format yuv420p -video_size 1920x1080 -framerate 30 output.yuv
```